# Lecture notes: what a Compliance API 400 message points at

Many rejections from the Claude Compliance API share status 400 and type `invalid_request_error`. Code should match on that status and type, since message text might be reworded over time. For a person debugging, though, the message identifies the faulty piece of the request, and it does so in several ways.

**It can point at a name.** The API refuses query parameters an endpoint does not define, so a typo cannot quietly widen a result set. The reply quotes the offender and suggests a correction for near misses, such as a forgotten `[]` suffix or brackets written where a dot belongs:

```text
Unknown query parameter: 'created_at[gte]'. Did you mean 'created_at.gte'?
```

**It can point at a position.** For array parameters, the element's position comes right after the parameter name. Here the item at position 0 is not a supported activity type and needs replacing:

```text
activity_types[].0: Input is not one of the permitted values.
```

**It can point at a constraint.** The number below is the ceiling for the endpoint just called; other list endpoints define their own `limit` ranges:

```text
limit: Input should be less than or equal to 1000
```

**It can point at the value sent.** The Activity Feed repeats an `after_id` or `before_id` that is neither a cursor the API issued nor a well-formed activity ID:

```text
Invalid activity_id format: 'activity_invalid123'
```

To avoid this last error, reuse the `first_id` or `last_id` returned with the previous page and stop paging once `has_more` is `false`.